A warehouse voice assistant runs on self-hosted Claude Managed Agents through the company's own model gateway, whose format isn't `anthropic-messages`. The developer knows the backend offers a faster serving option for the model, yet saving the agent with `speed` set to `"fast"` fails.

The server's default explains this. Fast mode is off by default with the `bedrock` inference provider and with a `gateway` in any format other than `anthropic-messages`. When the provider does serve fast mode for a model, the developer sets `fast_supported` to `true` in that model's entry, and agents request it with `speed` (`Speed` in C# and Go).

Provider support should be confirmed before setting the flag. If the provider doesn't serve the model in fast mode, the agent can be saved but its turns can fail. Moving to `vertex` wouldn't help, because fast mode is not available with `vertex`.